**Q: I came across something called Omega Point in the Claude marketplace. What kind of company is that, and who is it meant for?**

Omega Point describes itself in its Claude marketplace listing as "the AI-native investment intelligence platform for hedge funds, asset managers, and allocators." Its stated purpose is to turn market, index and portfolio data into decisions, with institutional risk, performance and factor analytics gathered in one place. The audience it names is therefore professional investors of those three kinds. The listing offers a connector that lets Claude run Omega Point's analytics over a user's portfolio, and using it requires an Omega Point account.